"I want a line of commentary after every single action," says the client commissioning a data-migration tool for a chain of gyms. The contractor, who builds on Claude Fable 5.2, needs to set expectations.

Two techniques combine to increase interactive updates. One is a harness reminder, appended as a turn-scoped system message (beta) after several silent tool-calling steps, where mid-conversation system messages are supported. The other is system prompt text asking for an opening line, brief updates, and a closing recap that stands alone. Even with both, Claude Fable 5.2 should be expected to make runs of several tool calls between updates.

Claude Fable 5.2 works well on long-running asynchronous tasks, and Anthropic recommends it for work where nobody needs frequent updates. The contractor can propose running the migration as a background job instead of a narrated one.